Duplicate records appear when code registers an end customer with the Claude API every time it needs that customer's ID. A matching identifier from your own system won't stop them: your ID goes in `reference_id`, which is allowed to repeat across user profiles, and the API creates a new user profile even when the value already exists. The cause is that `POST /v1/user_profiles` is not idempotent. Call it once per end customer, keep the opaque ID beginning with `uprof_` that comes back, and read that saved ID for all later requests.